**If I `/rewind` in Claude Code to a turn from a couple of hours back, surely that cache entry expired long ago?**

Not if you've kept working since. `/rewind` cuts the conversation back to an earlier turn, leaving the same history the cache was built from at that point, with the system prompt and project context unchanged. The next request therefore hits that earlier entry. Each later turn read through the same prefix (the start of the request), which kept it warm even when the original turn is older than the time to live, or TTL. Restoring file checkpoints along with the conversation makes no additional difference to the cache.